Staff at a public library's catalog assistant looked into several flagged questions about lock mechanisms and concluded that nothing was wrong. Their developer wonders whether an all-clear needs much more than a one-word upload.

In Enterprise Frontier Safeguards (beta) on Claude Platform, Anthropic's request to investigate is a Safety Case, and clearing it still takes a complete response file. The file sets `determination` to `no_violation` and carries three other required fields: `schema_version` as the number `1`, `case_id` with the case's `rvc_` ID, and `submitted_at` as an ISO 8601 time with an offset, such as `Z`.

```json
{
  "schema_version": 1,
  "case_id": "rvc_01Hq3Zt8KpWv5NcR2yLbXs7D",
  "submitted_at": "2026-11-24T09:30:00Z",
  "determination": "no_violation",
  "policy_categories": []
}
```

The empty `policy_categories` list is allowed, and so is dropping the key. Naming any category alongside `no_violation` makes the file invalid.